Claude.ai can be used before any integration code is written to find failure modes, according to Anthropic's October 27, 2025 article "How to integrate APIs seamlessly." The article recommends asking which scenarios trigger timeouts, rate limiting or authentication failures. Its example prompt is: "What could break with this payment API during high traffic? Include rate limiting and timeout scenarios." Anthropic says Claude then outlines common culprits such as token expiration windows, connection pooling limits and idempotency requirements.